**Incident review: overnight tutoring sessions broke at 00:00**

**Summary.** Our tutoring service calls `claude-opus-5-5` on the Claude API and sends thinking blocks back on every turn. Sessions that crossed midnight began failing with 400 errors, while sessions started after midnight worked.

**Cause.** Claude Opus 5.5 has preserved thinking, so each such request gets a prefix check, a comparison of the content that came before each thinking block. Our request builder wrote today's date into `system` on every call. When the date rolled over, `system` changed and all the thinking already in those conversations became invalid. Only existing thinking that follows a change is invalidated, but `system` precedes every block. New sessions had no such thinking.

**Fix.** The system prompt now stays as it was when the session opened, and a new date is stated in a message at the end. We also stopped rebuilding `system` for lesson modes and instruction files. Instructions we write ourselves are appended to `messages` as a `role: "system"` entry. Text that other people can edit needs different handling and is tracked separately.

**Standing rules.** The service is now append-only:

1. Assistant turns are replayed exactly as the API returned them, including thinking blocks with empty text.
2. `system` and `tools` are built once per conversation and reused.
3. Updates become new messages at the end and are never moved or removed.

**Follow-up.** The 400 error made this bug visible, but a failed check is not guaranteed to produce one. The result depends on the model, and Claude Opus 5.5 is marked "Possible 400 error". Our client will handle both the rejection and the case with no error.